**`latest_version_id` on `anthropic_skill`**

`latest_version_id` is the attribute of the Anthropic Terraform provider's `anthropic_skill` resource that shows the skill's newest version. A skill here is a folder of files that the resource publishes, and each apply that changes one of those files publishes a new version. An agent that lists the skill in its `skills` argument without a `version` uses the latest version.